**Troubleshooting: API connection error when calling the Claude API**

**Symptom.** A request to the Claude API fails with an API connection error.

**Likely cause.** This error usually points to a problem on your end. Three things are the common suspects: your firewall, your network, or a VPN. A firewall is a system that allows or blocks traffic according to rules. A VPN (virtual private network) routes your traffic through another network before it reaches its destination. The Claude API endpoint is the address to which your requests are sent.

**What to try.**

1. Look for a block. Check whether any firewall rules or network restrictions are stopping the connection to the Claude API endpoint.
2. Remove the block. Configure your firewall or your network settings so that they allow the connection.
3. Rule out the VPN. Make sure you are not using a VPN at the time you run the request.

**How the steps match the causes.** The first two steps address the firewall and the network: one finds the rule or restriction that is in the way, and the other changes the settings to let the connection through. The third step addresses the VPN.

**Caveat.** A cause on your end is the usual explanation for a Claude API connection error, which makes it the place to start looking. It is not guaranteed to be the cause in every case.